**Now that sessions run in the cloud, can I uninstall the desktop app and use Cowork from the browser only?**

Keep it if your tasks touch your computer. Desktop is the full Claude Cowork experience, and four capabilities work from web and mobile only through the Claude Desktop app: local file access, local connectors (including plugins with local MCP servers), browser use, and computer use, where Claude clicks, types, and navigates your screen.

The app must be open on your machine for these, even when the session itself runs in the cloud on Anthropic's servers. With the app closed, a cloud session keeps running but can't reach your local files.